An alerting rule at a language-practice chat company pages the prompt team whenever Claude Platform returns a 400 error. Lately some of those pages concern well-formed requests, and the prompt team can't find anything to correct.

In a workspace with Enterprise Frontier Safeguards (EFS) on, Anthropic can refuse a request with a 400 error over approval. The field `error.details.error_code` identifies these refusals, and it holds one of three values. In Python, on the parsed JSON error body:

```python
APPROVAL_CODES = {
    "storage_not_approved",
    "human_review_exemption_not_approved",
    "access_transparency_not_approved",
}

def is_approval_error(body):
    details = body.get("error", {}).get("details") or {}
    return details.get("error_code") in APPROVAL_CODES
```

Matches can go to whoever manages customer approvals, starting with a check that the request carries an approved user profile ID. A workspace without EFS can also return `access_transparency_not_approved`.